# Decision Guide: Bringing PubMed to a Research Group with Claude

**Does the PubMed connector fit the work?** It suits people who work from biomedical literature. This remote connector ties Claude directly to PubMed, the U.S. National Library of Medicine's database of more than 36 million citations. Claude can then use abstracts and full papers to explain experimental approaches, identify key findings, assess novelty and applicability, and point to papers worth deeper exploration.

**Is the information you need published research?** The connector reaches publicly available research articles only. Personal health information and patient data are not accessible through it, so it does not serve tasks that depend on them. Search queries are used only to retrieve relevant articles.

**What does it cost?** The integration is free for all Claude users, and PubMed is a free public resource.

**Which route should you take?**

- *Colleagues will ask questions in Claude, and you are on a Team or Enterprise plan.* An organization Owner adds the connector. The Owner opens Admin settings > Connectors, clicks "Browse connectors", clicks "PubMed" and then clicks "Add to your team".
- *You are building your own application that searches PubMed programmatically.* Use Claude's Messages API with the MCP connector, which attaches an MCP server to a request. The PubMed server's URL is `https://pubmed.mcp.claude.com/mcp`. This route has two requirements: an Anthropic API key and the beta header `anthropic-beta: mcp-client-2025-11-20`.

The first route involves no code, while the second gives developers PubMed search inside software that they write.